"It won't connect, and I can't tell why." A support engineer at a small software firm is trying to reach a remote HTTP MCP server from Claude Code, and the server refuses the connection.

Claude Code 2.1.329 added a "Server message" row to a server's page in `/mcp`. When a remote HTTP MCP server refuses the connection, the row shows the JSON-RPC error message from that server. The engineer runs `/mcp`, opens the server's page and reads the message there.

The release added a diagnostic row to `/status` too. If a colleague wonders why a marketplace managed by the company is not updating, the "Marketplace auto-update" row in `/status` names the managed marketplaces that get no automatic updates and gives the reason.